**Limiting Claude API federation to one IAM role**

If only one IAM role in an AWS account should get federated Anthropic tokens, its Workload Identity Federation rule has to name that role in full. A wildcard such as `arn:aws:iam::123456789012:role/*` takes in every role in the account, giving token access to whoever can assume one of them. The narrow form is `subject_prefix: "arn:aws:iam::<account>:role/<role-name>"`, written with no `*` at the end.